**Raw data permission in the Zoom Meeting SDK for Windows**

Raw data access in the Zoom Meeting SDK for Windows is gated by permission. The partner-built Zoom plugin, kept in Anthropic's knowledge-work-plugins repository, lists four qualifying conditions in its Windows reference, and any one of them is enough. The app can have host status, it can have co-host status, it can hold recording permission given by the host, or it can hold a recording token. That token is named `app_privilege_token`, and it appears as a field of the `JoinParam4WithoutLogin` structure:

```cpp
const wchar_t* app_privilege_token; // App privilege token (for raw data)
```